Letting Claude keep reading `acme/api` while one Claude Tag Bundle stops granting writes calls for a single request with two lists. In the Python SDK, pass `repositories=["acme-labs/*", "acme/web"], read_only_repositories=["acme/api", "acme/docs"]`. If an `owner/*` entry covers the GitHub repository, replace that entry too. The downgrade affects this Bundle alone: in a channel where a different Bundle grants write access, Claude is still able to write. The request is the Bundle repositories `update` method of the Claude Tag API, in beta for Claude Enterprise organizations only.